**What gets stored again on each new question**

A novelist's assistant app, built by Sofia on the Messages API, starts with a pasted chapter and continues with dozens of follow-up questions. Sofia worries that storing the conversation for reuse means storing the chapter afresh every time.

Automatic caching avoids that. When she passes `cache_control={"type": "ephemeral"}` to `messages.create()` in the Python SDK on every request, the API puts the cache marker at the end of the request, which is the end of the writer's newest message. Everything up to and including that message is cached.

On the next turn, the messages from the earlier request, including the chapter, are read from the cache. Only the newer messages, Claude's last reply and the writer's latest question, are written to it. This holds as long as earlier messages are resent exactly and the cache hasn't expired.